A response of `{"code":124,"message":"Invalid Access token"}` from the Zoom AI Services Scribe transcription API should be read as a genuine upstream authentication failure and not blamed on transport. Diagnosis of a Scribe auth failure means inspecting the `iss` value, the `exp` window and how the credentials are currently labeled in the portal. This advice is from "Common Drift and Breaks", the Scribe troubleshooting guide that ships with the partner-built Zoom plugin in the anthropics/knowledge-work-plugins repository.